A hobbyist picked up an unlabeled M5Stack board at a swap meet and needs to know which firmware image fits it. In the m5-onboard skill from Anthropic's cwc-makers plugin, the Identify stage covers this. Alongside finding the port, `detect.py` reads the signature of the factory-test partition and/or scans the I2C bus once UIFlow firmware is installed. It compares what it finds against `references/hardware_signatures.md` and suggests a firmware variant such as Basic-16MB, Core2, CoreS3 or Cardputer-Adv.

The hobbyist should not look for a `detect.py --identify` flag, because there is none. The variant is chosen on the orchestrator with `onboard.py --variant`, whose default is `cardputer-adv`:

```
python3 scripts/onboard.py --apps buddy --variant cardputer-adv
```

Before UIFlow is flashed, `detect.py` cannot tell a Cardputer from a Cardputer-Adv, so the skill has Claude ask a user who says only "Cardputer".